Get Chat Project Usage is the Claude Enterprise Analytics API endpoint that supplies names for project IDs beginning with `claude_proj_`. Those IDs appear in Usage and Cost Analytics API reports grouped by project, a beta grouping for Claude Enterprise organizations, and the reports carry no names of their own. Authenticate with the Analytics API key that fetched the report; a second key isn't needed. The endpoint can leave a project without a name, so a successful call doesn't guarantee a label for every ID.